**Why is Claude taking screenshots after it edits my files?**

I asked for a small CSS change in the Code tab of Claude Desktop. Before replying, it took screenshots and looked for errors, and I never turned anything like that on.

**Answer:** You are seeing auto-verify, controlled by the `autoVerify` setting, and it is on by default. With it enabled, Claude automatically verifies code changes after editing files: it takes screenshots, checks for errors, and confirms that the changes work, all before completing its response. Nothing has to be configured to get this behavior. If you would prefer not to have it, you can disable it for a project by adding `"autoVerify": false` to `.claude/launch.json`, the preview configuration file.